Managing what an agent can access and logging its activity are both governance tasks that AWS customers can handle with controls they already use: IAM for agent access and CloudTrail for the activity log. Anthropic says teams can build agents under these existing AWS governance controls with Claude Managed Agents for Amazon Bedrock, announced at AWS re:Invent as a public preview.